The release pipeline at a grocery delivery startup sets, on every merge, which repositories Claude may only read from Slack. One afternoon `acme/api`, which the pipeline had made read-only that morning, turned up with write access again, and the pipeline logs showed no run in between.

The likely cause is an edit in claude.ai. The pipeline updates a Claude Tag Bundle (the grant of GitHub access for Claude wherever the Bundle is attached in Slack) through the Claude Tag API, a beta for Claude Enterprise organizations only. The Bundle's lists can't be locked, so a person's later edit in claude.ai overrides what the pipeline sent.

The reverse holds too. The pipeline's next update replaces each list it sends, removing any repository left out, including one that a person added in claude.ai after the pipeline last read the list.